# Six rules for a Claude Code session on a GPU cluster

Binder Gauntlet, in Anthropic's anthropics/life-sciences repository, is a guide to designing and checking de novo miniprotein binders. Its Route B keeps Claude Code in charge of the design loop but turns each GPU step into a batch job submitted with `kubectl` or `sbatch`. The cluster guide describes this route as written down and not yet run on a customer's cluster.

No wrapper script is supplied. The user instead pastes six rules into the first message of the session:

1. Stay in the box.
2. Name, label, and remove narrowly.
3. Bounded jobs only.
4. One job per tool per batch of candidates.
5. On failure, change something.
6. Pull back tables and selected models.

The first rule confines the session. Each `kubectl` command states `--context <ctx> -n <namespace>` explicitly instead of trusting whichever context is current, each `sbatch` names its partition, and cluster-scoped commands are never run.

The second rule protects other users of the namespace. Objects take the name `<run-id>-<step>-<suffix>` and the labels `app=binder-design,run=<run-id>`. To delete one, the session lists what carries both labels and then removes it by exact name. It never deletes by a single broad label or across namespaces, since a broad selector in a shared namespace removes other people's work.

The fourth rule is about cost. Loading a model costs more than scoring one more complex, so candidates are grouped into one job per tool and never given a job each. Concurrent jobs are limited to the GPU quota the user states, and long steps run in the background while the session reads earlier results and keeps the report current.